The Slack × Claude Managed Agents example is a runnable app for Claude Managed Agents, Anthropic's hosted runtime for stateful, tool-using agents. It used to sit in the `managed_agents/slack` directory of the `anthropics/claude-cookbooks` repository on GitHub. It has since moved out of that repository and now lives in the Claude Quickstarts repository, `anthropics/claude-quickstarts`, under `managed-agents/slack`. The new path is spelled with a hyphen in `managed-agents`, where the cookbooks path used an underscore.